What can Claude Opus 5 do, and where are its limits? A person can read the answer on a specification table, but software needs a programmatic way to get it. Claude Platform supplies one for this legacy model, whose Claude API ID is `claude-opus-5`: limits and capabilities are retrieved by querying the Models API.